**What was HumanLayer building once it got into Y Combinator?**

After landing in Y Combinator's F24 batch, the HumanLayer team went all in on an API and SDK (software development kit) that lets AI agents contact humans. According to Anthropic's November 2025 article on three YC startups, agents could use it to ask people for feedback, input and approvals across Slack, email, SMS and other channels. This followed the August 2024 prototype by Dexter Horthy, an agent that coordinated with humans in Slack and had basic human approval steps for database cleanup.